Run after run, the same 503 from the Compliance API local session endpoints keeps appearing: what next? Look at status.anthropic.com if you suspect a service-wide incident. If the error concerns captured content in an organization with a customer-managed encryption key, confirm first that the key is usable, and get in touch only when the error outlasts that check. For any of these recurring conditions, the person to contact is your Anthropic representative, and the value to send is the failed response's `request-id` header.